A physical therapist is thinking about having AI build an exercise-reminder app. His worry is what happens when the app crashes or a button fails, because he could not read an error message or choose the underlying technology.

Anthropic's case study on Emergent describes how Claude, with no version named, handles these jobs in Emergent's platform. For autonomous debugging, Claude analyzes stack traces, which are the reports of where a program failed. It then identifies root causes and implements fixes without human intervention. For the interface, Claude uses vision capabilities to verify UI (user interface) functionality through visual testing. Claude also makes architecture decisions on Emergent: it selects appropriate tech stacks, the sets of technologies an application is built on, and implements design patterns.